**Sorting AWS accounts before linking them for user profiles**

Go through the AWS accounts that will send user profile IDs to Claude on Amazon Bedrock and ask of each one whether you want Enterprise Frontier Safeguards or zero data retention (ZDR) for it. A yes to either means the link always begins on the AWS side; ask your Anthropic account team for the steps. Accounts with a no to both are linked from the Verification Portal, and you then report the linked accounts to your account team.